The two example compliance statements in the NIH/FDA clinical trial protocol template, bundled with Anthropic's clinical-trial-protocol skill, agree on the timing of Institutional Review Board (IRB) approval. Each says, "Approval of both the protocol and the consent form must be obtained before any participant is enrolled." Each also requires the IRB to review and approve any amendment to the protocol before the changes are implemented in the study.